A landscaping company wants requests for one hostname to land on its quotes MCP server, and the developer assumes that full hostnames go in the routing table.

Only the subdomain goes there. The proxy in MCP tunnels on Claude Platform (research preview) resolves a request in two steps, both driven by `config/mcp-proxy.yaml`. First it strips the `tunnel_domain` suffix from the incoming hostname, which is why `tunnel_domain` is required. Then it looks up the leftover subdomain as a key in `routes`.

```yaml
tunnel_domain: abcd1234.tunnel.anthropic.com
routes:
  echo: http://hello-mcp:9000
```

With this config, `echo.abcd1234.tunnel.anthropic.com` becomes `echo`, which maps to the sample MCP server at `http://hello-mcp:9000`. The quotes server gets its own line in the same form: subdomain, colon, upstream URL. `routes` is a flat map from subdomain to upstream URL and must not be written as a list.